When Claude Code's OpenTelemetry exporter hits a problem such as a Prometheus port collision, the diagnostic error is by default visible only with `--debug`. Someone running a `-p` session or an Agent SDK session can have those errors sent to stderr without that flag. On Claude Code v2.1.179 or later, this is done by giving the environment variable `CLAUDE_CODE_OTEL_DIAG_STDERR` the value `1`, for example in `~/.claude/settings.json`:

```json
{
  "env": {
    "CLAUDE_CODE_OTEL_DIAG_STDERR": "1"
  }
}
```